**What fast mode draws from for Claude Code subscribers**

For subscribers, fast mode in Claude Code draws from usage credits. The release of December 10, 2026, version 2.1.345, made this visible by adding a notice. A subscriber who launches Claude Code with fast mode already on sees it during startup, and the same information is shown in `/fast`.